A data engineer at a retail chain has accounts with several developer services and is tired of generating secret keys and finding places to keep them. He would like to link his coding assistant to the accounts he already has by signing in a single time.

Claude Code has native OAuth support for remote MCP servers, the servers that expose a third-party service's tools and resources and are added by a vendor's URL. OAuth is the means of authenticating here, and Anthropic says the support ensures secure connections to existing accounts. The user authenticates to a server once, and Claude Code handles the rest. As Anthropic's June 18, 2025 announcement put it, there are "no API keys to manage or credentials to store."